**Downloading a chart that Claude's shell command saved**

To download a chart Claude generated with the Claude API code execution tool, an application needs a file ID to hand to the Files API. Every file the shell command leaves in `$OUTPUT_DIR` (the directory provided to each Bash call) gets its own list entry with a `file_id`, and that list is the `content` field of the `bash_code_execution_result`. The same result says how the command went: a zero `return_code` means it worked, any other value means it failed, normal output appears in `stdout`, and failure messages appear in `stderr`.